**What does Endform actually do? I keep seeing it mentioned next to Playwright.**

Endform is a service for running Playwright tests. It takes the Playwright test suite that a team already has and runs it in parallel, meaning that several tests execute at the same time instead of one after another. Its listing in the Claude plugin marketplace says that this makes runs "up to 10x faster". That figure is the listing's own claim, and it is an upper bound, so a given suite may see a smaller gain. The listing also describes a second job beyond speed: Endform helps a team keep its suite healthy as the suite grows.